**Can Claude do web stuff for me without taking over my browser?**

*I live in about forty tabs and don't want Claude messing with them. Is there a way to give it the web part of a job and keep my own browsing separate?*

Yes. Claude Desktop has a built-in browser for this purpose: you hand off the web portion of a task and your own tabs stay yours. The browser opens beside your conversation, and you can watch Claude visit pages, click, and fill in forms there.

Be careful about one thing. Any account you sign in to inside the built-in browser stays available for future tasks, so pick those sign-ins with care.